**I'm poking around the waypoints folder after running the clinical-trial-protocol skill from anthropics/healthcare, and I'd like to know which existing files the final concatenation step actually touches. Can you tell me?**

Step 5, which concatenates the final protocol, updates two JSON metadata files in the `waypoints` folder, where the skill stores its working files. In `waypoints/02_protocol_metadata.json`, step 5 is marked complete and the final file path is added, with fields such as these:

```json
"final_protocol_file": "protocol_complete.md",
"step_5_status": "completed",
```

The second file is `waypoints/intervention_metadata.json`, where step 5 is also marked complete: `"05-concatenate-protocol"` appears in its `completed_steps` list. Apart from these two updates, the step creates `waypoints/protocol_complete.md` and preserves the three protocol section files that it combines.